**Q: I assumed that any connector I add in Claude for Government goes to the whole agency, in every Claude product. Is that right?**

No, on both counts. A connector, the link between Claude and a service's Model Context Protocol (MCP) server, reaches the people whose settings you are editing at the moment you add it. That can be everyone in the tenant, everyone in one organization, or the members of a single directory group. Whichever audience it is, Claude for Government delivers the connector only to the products you select, and with the tool policy you set. The tool policy determines which of the server's tools are available to members. A product that you don't select doesn't receive the connector.